Changing an answer given during setup of Anthropic's commercial-legal plugin (claude-for-legal repository) doesn't require starting over. To re-check which integrations are connected, run `/commercial-legal:cold-start-interview --check-integrations`. To redo a single part of the interview, run `/commercial-legal:cold-start-interview --redo <section>`, or use `--redo` alone for the whole interview. A small fix can be typed straight into the file that holds the answers, because it is plain text. That file is the practice profile, stored at `~/.claude/plugins/config/claude-for-legal/commercial-legal/CLAUDE.md`.